A developer maintaining a recipe-planning app still has a model ID hard-coded from long ago and wonders whether to keep it simply because it still answers. On Claude Platform, older Claude models might remain available, but the guidance is to default to the latest models where possible. MTok below means million tokens.

| Model | Input / MTok | Output / MTok |
| :-- | :-- | :-- |
| Claude Fable 5.2 | $8 | $40 |
| Claude Opus 5.6 | $4 | $20 |
| Claude Sonnet 5.6 | $2 | $10 |
| Claude Haiku 5.5 | From $0.10 | From $0.50 |

Token limits don't separate these four models. Each offers a context window of 1M tokens and a max output of 128K tokens. The recipe app can therefore move to any of them with the same capacity, and Anthropic's migration guides cover the move.